**A Claude plugin for Redis best practices**

Developers who want best-practice guidance on Redis caching, vector search or performance optimization can find it in the Claude plugin marketplace. One plugin there covers those three subjects together with Redis data structures and the Redis query engine, making five topics in total. That plugin is named Redis Development, and its marketplace slug is `redis-development`.